A 400 invalid-request error partway through paging a service account's workspaces in the Claude API can come from a stale cursor. Removing the membership, deleting the workspace or archiving the service account each leaves the cursor with no active membership to match. The fix is to begin again at the first page rather than resend the old value. The cursor in question is the `page` parameter, filled from a prior `next_page`, on List Workspaces For Service Account (`GET /v1/organizations/service_accounts/{service_account_id}/workspaces`).